A freelance web developer, Tomás, shows git details in the bottom bar of Claude Code and wants to stop querying git on every redraw. He is unsure how to decide when saved values are too old.

The Claude Code status line is a bar filled by a script of his choosing, and its caching example offers a simple rule. It sets a constant named `CACHE_MAX_AGE` to 5 seconds:

```bash
CACHE_MAX_AGE=5  # seconds
```

Git commands run in only two cases: when the cache file does not exist, or when it is older than 5 seconds. On every other run, the script skips git and reads the branch and counts from the file. The Bash, Python and Node.js versions of the example all use the same 5-second value, so Tomás can follow whichever language his script is written in.